**Two answers to one call**

A lab notebook assistant kicks off protein simulations that take many minutes. Its developer answers each call at once with a "started" note and sends the real numbers afterward. After a cleanup trimmed the list of tools sent with each request, the Claude Messages API began rejecting the follow-up with a 400 error.

This pattern is async tools, and it has a condition. A `tool_result` can set `status: "running"`, or follow an earlier result of the same call, only when the call's tool is a custom tool that the request defines. Both halves of the pattern depend on it: the first running result and the later one. The cleanup dropped the simulation tool's definition, so neither was allowed. Defining the simulation tool as a custom tool in the request again meets the condition.